**Q: Can you show me a concrete case where an eval showed that a prompt edit helped?**

The Claude Academy course "Claude with Google Cloud's Vertex AI" gives a worked example of prompt evaluation, in which three test questions go through Claude and a grader's scores are averaged. Prompt v1 was this Python template, and it scored 7.66:

```python
prompt = f"""
Please answer the user's question:

{question}
"""
```

Prompt v2 added one more specific instruction and scored 8.7:

```python
prompt = f"""
Please answer the user's question:

{question}

Answer the question with ample detail
"""
```

The higher score for v2 is objective evidence that adding "Answer the question with ample detail" improved the prompt's performance in that example.